**Q: After Claude simplifies a text for me, I end up reading each version side by side with the original to see what happened. It takes forever. Is there a faster way to check?**

Add one line to your prompt asking Claude to list what it changed and what it left out, and review that list. You then check the decisions Claude made instead of comparing every output with the original yourself. This works whenever Claude is rewriting, simplifying or adapting something you supplied. When requesting leveled reading handouts, for example, you could end the prompt with "List the vocabulary you simplified for Level A," or ask more broadly for all changes and omissions alongside the output.